**After adding a skill in Claude, do I need to attach it to each chat or tell Claude to switch it on?**

You don't need to do either. Once you have added a skill, Claude recognizes it and loads it automatically when the task you describe references the skill's name or description. With a quarterly business review skill in place, for instance, asking for that presentation is enough for Claude to load it and apply your structure.

The condition is the match between your request and the skill's name or description. Claude's thinking shows "Reading [your skill's name]" when the skill loads. If that line is absent, adjust your wording or the skill's, or mention the skill by name. Skills also need Code execution and file creation turned on.